The email-sequence skill in Anthropic's Marketing plugin asks for A/B test suggestions as part of every delivered sequence. Claude is told to recommend 2-3 tests, with subject lines, call-to-action (CTA) text, send time and email length named as things to test. For these tests, the suggestions should state what to test, how to split and how to measure the winner.